Picking up an issue from a Slack channel with nobody tagging it, or spotting a spike while monitoring production and triaging it independently, is work that feels "like a real engineer on the team" when done correctly, in the words of Cognition's Silas Alberti. Both abilities were already in the product by July 10, 2026, and the product is Devin, the AI software engineer built by Cognition.